The MCP client, in the Model Context Protocol (MCP), is the component that links an application server to MCP servers. It works as a communication bridge: on one side is the server you write, and on the other is an MCP server offering tools, such as a server for GitHub. Your application reaches every tool that MCP server provides through the client, which makes the client the access point for those tools.